The "Organization policy" line, added to `/status` and `claude doctor` in Claude Code 2.1.261, says why your organization's policy could not be loaded. One such reason is a proxy not passing the endpoint through. The release also improved handling when the API sends no response headers: the retry now waits up to `API_TIMEOUT_MS`, 10 minutes by default, instead of another 3 minutes, and the messages say what to change.